**Changing Zoom Phone call handling with a way back**

An integration that edits Zoom Phone call handling can roll back if it has stored the previous settings, and that is the last of five recommended steps. The work begins with a `GET` that captures the current settings as a snapshot. Patch payloads come next, kept small and typed and built per subsetting (a named part of the settings). Business hours, closed hours and holiday hours are then updated independently of one another, and external phone numbers are checked for E.164 international number formatting. The sequence is the practical implementation pattern in `call-handling-patterns.md`, from the phone skill of the partner-built Zoom Plugin for Claude.